A legal operations manager is booking time with the general counsel to work on an internal AI policy. He wants to know what will happen in the session, and at which point the GC's input is needed.

The policy-starter skill in the ai-governance-legal plugin (Anthropic's claude-for-legal repository) sets out a fixed order for Claude. First it reads the practice profile, the file describing the team. Next comes a scope interview about sections, audience and deployment context. Claude then runs a web search for current published model policies and guidance, and drafts the selected sections from them with `[review]` flags on choice points. After that it outputs the package: draft header, sources block, reviewer note and adoption checklist. It closes with a next-steps decision tree.

The questions come early, in the scope interview, before any searching or drafting begins.